# Notebook validation in the Claude Cookbooks

The anthropics/claude-cookbooks repository relies on automated tools to maintain code quality. Its CONTRIBUTING.md groups three of them as the notebook validation stack. The first, nbconvert, executes notebooks for testing. The second, ruff, is a fast Python linter and formatter with native Jupyter support. The third, Claude AI Review, is code review performed using Claude.

One policy concerns what stays in a notebook file. Notebook outputs are kept in the repository on purpose, because they demonstrate to users what results to expect.

Alongside the stack, the repository ships three slash commands, which are commands typed with a leading slash. Each works in Claude Code during local development and in GitHub Actions CI, the repository's continuous integration pipeline. `/link-review` validates the links in markdown files and notebooks. `/model-check` verifies that Claude model usage is current. `/notebook-review` performs a comprehensive notebook quality check. In Claude Code they are invoked like this:

```bash
/notebook-review skills/my-notebook.ipynb
/model-check
/link-review README.md
```

The definitions of these commands are stored in `.claude/commands/`, and that one directory serves both local and CI use. The commands become available automatically when someone works in the repository with Claude Code. Because they apply the exact same validation logic as the CI pipeline, a contributor who runs them locally can catch issues before pushing.